Five readers give notes on each script uploaded to a screenwriting-feedback service: one on plot, one on dialogue, and so on. Each reader is a separate Claude API request beginning with the same long screenplay, and all five are fired at once. The developer expected four of them to reuse the prompt cache from the first, but none did.

This is how prompt caching behaves under concurrency. Claude API requests sent at the same moment don't share a cache, even when they start with identical content. The rule applies directly to subagents, meaning concurrent requests that each handle one subtask in their own context.

Running the readers concurrently still means the service waits for the slowest reader rather than the sum. Its time and cost estimates, though, should not assume cache sharing among the simultaneous requests.